Claude Sonnet 4.6 shows how long context is billed on most recent Claude models. Its base input price is $3 per million tokens, so 9k uncached input tokens cost $0.027 and 900k cost $2.70, both at the same per-token rate. The full 1M token context window comes at standard pricing on Claude 4.6 and later models and on Claude Mythos Preview. Claude Haiku 5.5 is excluded from this rule: it charges higher prices when a prompt exceeds 100,000 tokens.